**Python SDK: do `effort`, `max_tokens` and the task budget all go in the same dict?**

Two of them do. `effort` and `task_budget` share `output_config`, while `max_tokens` is its own top-level argument. Task budgets (advisory token allowances for an agentic loop) are in beta, so call the beta client and pass the header through `betas`:

```python
client = anthropic.Anthropic()

with client.beta.messages.stream(
    model="claude-opus-5-6",
    max_tokens=128000,
    output_config={
        "effort": "high",
        "task_budget": {"type": "tokens", "total": 64000},
    },
    messages=[
        {"role": "user", "content": "Find the slowest tests and suggest fixes."}
    ],
    betas=["task-budgets-2026-03-13"],
) as stream:
    response = stream.get_final_message()
```

The stream is opened as a context manager, and `get_final_message()` returns the final message. This request gives `claude-opus-5-6` a 64,000-token budget for the loop at high effort.